**Q: New to Claude Code. Settings are labeled User, Project, Local, Managed, or "Any file". Which actual files do those mean?**

Those labels are scopes. A key's scope names the files that the key can go in:

- `User` is `~/.claude/settings.json`.
- `Project` is `.claude/settings.json`.
- `Local` is `.claude/settings.local.json`.
- `Managed` is the settings your organization deploys.
- `Any file` means all four of the above.

As examples, `availableModels` has the scope `Any file`, so any of the four can hold it, while `allowedProviders` is `Managed` and goes only in what your organization deploys. A key marked `User or managed`, such as `autoMode`, goes in `~/.claude/settings.json` or in managed settings, not in the project or local file.